For a same-stack uplift, the `modernize-verify` command of the code-modernization plugin for Claude Code requires a measured baseline. The numbers in `BASELINE.md` count only when backed by a per-test result file (JUnit or `.trx` XML), a per-test JSON map such as `{"<test id>": "PASS"}`, or a raw runner log with a summary line. That evidence is kept in `analysis/$system/baseline/` (`$system` is the system name) or named on a `BASELINE.md` line starting with `Recorded:` or `Machine-readable:`. A table typed by hand, or a file of bare counts, is only PARTLY PROVEN.